**Our staff keep their work sites open and logged in all day in Chrome. Which Claude browsing option works right on those pages?**

Claude in Chrome fits that need. It's a Chrome extension that lets Claude work on the page a user already has open in Chrome, using the accounts that the user is already signed in to there. The setup cost is that the extension has to be deployed by your organization or installed.

The other option on Claude Team and Enterprise plans, the browser built into the Claude desktop app, behaves differently. It works in the app's side panel and uses only the accounts that users sign in to there or import.